Whether to delete, rewrite or measure a change to earlier conversation turns depends on why the change exists. If the product relies on it, as with a compaction, the application looks for an append-only equivalent and uses that; lacking one, the team measures the edit and then decides. If nobody intended it, the edit is simply removed. This is the rule for fixes in a preserved-thinking migration on the Claude API, where rewriting sent history invalidates the `thinking` blocks that follow the edit.